Marcus maintains an admin panel where support managers browse the instruction packages his team has uploaded to Claude. The labels look like `refund-policy-check`, and the managers would prefer to read "Refund policy check (EU team)".

The Claude API's Create Skill endpoint (`POST /v1/skills`, in beta) has an optional form-data parameter for that, `display_name`, which takes a string or null. It is a human-readable label on a single line, up to 255 characters long. Marcus never sent one, so the API derived each label from the `name` in the frontmatter of the Skill's `SKILL.md` file. Because of that fallback, every Skill has a `display_name`. He now sends the friendlier text when he creates a Skill. The label is not unique, so two Skills can share it, and his panel uses the Skill's `id` as its key.